**When Excel wasn't fully quit before `defaults write`**

Enabling Office developer extras with `defaults write` while Excel has not fully quit can leave the Claude Office add-in invisible to Safari on macOS. The remedy in the debug command of Anthropic's `claude-for-msft-365-install` plugin is to kill the process and start the app again:

```bash
pkill -f "Microsoft Excel"
```

A missing macOS Developer Tools allowlist entry (the command's gate 3, the **Terminal** toggle on Sonoma and later) produces the same symptom, so check that too. In both cases Safari's Develop menu reads *"No Inspectable Applications"*.